**`platform: eks` and what it expects from the cluster**

Setting `platform: eks` in `cma-values.yaml` prepares self-hosted Claude Managed Agents for Amazon EKS. The chart then registers the `gvisor` RuntimeClass against a containerd handler named `runsc`, which your node group must already provide by registering gVisor's `runsc` under that name. Mark those nodes in two ways:

```text
label: cma.anthropic.com/sandbox-node=true
taint: cma.anthropic.com/sandbox-node=true:NoSchedule
```

The cluster itself needs the upstream Agent Sandbox controller, including its extensions, and a network plugin that enforces NetworkPolicy.